To discuss an open workbook, deck, document, or email with Claude while staying inside the Microsoft app, a person uses the add-ins called Claude for M365. The same add-ins accept requests to read what is there or to change it. They also let the person carry work from one app to another among Excel, PowerPoint, Word, and Outlook, with no need to step out of the app to do it.